**Q: My ad platform shows far more conversions than my CRM. Which does Anthropic's ad-manager skill say to trust?**

The CRM, your customer records system. The "good" ROI example in the gotchas file of the ad-manager skill (Anthropic's Small Business plugin) shows both sides. In its sample data, a campaign with USD 1,840 spent has 34 platform-reported conversions, while the CRM shows 19 tagged leads, 6 closed and USD 9,400 in jobs, which is a 5.1x return and USD 307 per closed job. The example advises steering by the CRM figure because it is the conservative one and is tied to money actually collected. The platform's count looks better because it includes people who saw the ad and called later without clicking.